# Decision guide: progress, intervals or warm-up in an MCP Inspector load test

Three flags control what you see of an MCP Inspector load test over time. Each answers a different need.

**To watch the run live, use `--load-progress <sec>`.** At that interval a line is written to stderr:

```
[load 12.0s] 1234 calls (1230 ok, 4 failed), 102.3/s, p50 12.1 / p99 40.2 ms
```

The counts are totals so far, while the completion rate and the p50 and p99 of successful calls describe the last interval. The line is prefixed `warm-up` during a warm-up and `stage N` in a stepped run. It never goes to stdout, and `--quiet` turns it off.

**To study the run afterwards, use `--load-interval <sec>`.** The summary gains an `intervals` array in which calls are bucketed by when they completed, empty intervals included, so a mid-run GC pause or slow leak stays visible. Every entry has `startMs`, `endMs` and the same counts, rates, latencies and message tallies as the totals.

**To exclude the opening calls, use `--load-warmup <sec>`.** The warm-up runs first over the same connections, and its calls are left out of every figure; the `warmup` block reports what it ran. `--load-duration` and `--load-requests` bound only the measured part. A warm-up that stops early ends the run with nothing measured. The flag is refused with `--load-steps` and `--load-ramp`, whose first stage already plays that part.

```bash
mcp-inspector --cli <server> --method tools/call --tool-name search \
  --tool-arg query=mcp --load --load-warmup 5 --load-duration 30 --load-interval 5
```

The final summary goes to stdout. On a terminal with no `--format`, or with `--format text`, it is a short table, in colour unless `NO_COLOR` is set, and mcpdo prints the same one. The web client shows it as tables.